Claude Console, at https://platform.claude.com/, is where a developer signs up or signs in before following Anthropic's introductory examples for Claude Managed Agents (beta). Those examples are written for the Claude API. Anyone on Claude Platform on AWS or on Claude Models on Google Cloud (Anthropic managed) follows that platform's own setup steps instead and adapts the examples.